**Memory quotas and server startup on Kubernetes in Managed Agents 0.20.0**

Each server of self-hosted Claude Managed Agents 0.20.0 needs an allowance of 6 GiB when a Kubernetes quota or policy caps memory, and it won't start without that. You can raise the allowance, or you can stay with the earlier limits on both memory and session size. The second choice takes one chart value, `server.resources.limits.memory`, which sits outside the `server.config` block:

```yaml
server:
  resources:
    limits:
      memory: 4Gi
```